**Archiving one thread of a session in the Claude API beta**

To archive a single thread rather than the whole session, a client of the Claude API beta sends a POST request to the thread's path with `/archive` appended. Archiving the entire session is a different call, `POST /anthropic/v1/sessions/{session_id}/archive`, which has no thread identifier. The thread-level call is shown below, and the beta reference names it Archive Session Thread.

```
POST /anthropic/v1/sessions/{session_id}/threads/{thread_id}/archive
```